**Our dashboard filters on `service.name = claude-code`, which I assumed covered all Claude Code usage. Why do the people working in the desktop app never show up?**

That filter only matches the default for terminal sessions. Claude Code's OpenTelemetry `service.name` resource attribute is `claude-code` by default in the terminal, but sessions started from the Code tab in the Claude Desktop app report `claude-code-desktop` by default. This applies to local, SSH and WSL sessions from that tab. Add `claude-code-desktop` next to `claude-code` in the filter so Code tab telemetry is captured too. Check your collector pipelines as well as your dashboards, because a filter on `service.name = claude-code` in either place misses those sessions.